`/clear` and `/compact` are two Claude Code commands that handle a growing conversation in different ways. `/clear`, also available as `/reset` or `/new`, wipes the conversation history so you start fresh, while project memory in `CLAUDE.md` stays. `/compact` summarizes the conversation so far in order to free up context, meaning room in the limited amount of text the model can hold at once. It accepts optional focus instructions after the command.